A new hire inherits a sailing route advisor. Its settings file gives Claude a fixed allowance of tokens to spend on reasoning, and a comment suggests tuning the number by hand. She is about to move the advisor to Claude Opus 5.6 and wonders whether to carry the allowance over.

That fixed token budget is extended thinking. On Claude Platform it is deprecated and belongs to earlier Claude models, so the new code should not be built on it. Adaptive thinking lets Claude match the amount of reasoning to each request. In Python on the Messages API:

```python
response = client.messages.create(
    model="claude-opus-5-6",
    max_tokens=16000,
    thinking={"type": "adaptive"},
    messages=[{"role": "user", "content": prompt}],
)
```

To get more or less reasoning, she adjusts effort, the setting for how readily and how deeply Claude thinks.